**How can I tell whether a shell command Claude ran in the sandbox succeeded, and where do its files show up?**

Look at the `bash_code_execution_result` object that the Claude API's code execution tool returns for each Bash command. It carries four fields. `return_code` is 0 when the command succeeded and non-zero when it failed. `stdout` holds the output of a successful run, and `stderr` holds error messages when execution fails. The fourth field, `content`, is a list with one entry for every file the command left in `$OUTPUT_DIR`, the directory from which generated files are captured. Each entry includes a `file_id` that you use to retrieve the file through the Files API.

```json
{
  "type": "bash_code_execution_result",
  "stdout": "total 24",
  "stderr": "",
  "return_code": 0,
  "content": []
}
```